# How to turn a year of freelance invoices into a finance dashboard with Claude

Claude, used through its chat interface, can take a freelancer's invoice records and return a cleaned-up spreadsheet with a dashboard, meaning a summary view of the key numbers.

**1. Gather the records.** Claude needs a spreadsheet or CSV file that holds the invoice data. A typical file lists the date, the client name, the project and the amount invoiced. Spend the preparation time checking that all the records are present rather than tidying them. Claude handles inconsistent date formats, blank rows, notes typed into cells and mixed formatting, and it can work from incomplete data too.

**2. Upload the file.** Click the (+) in the chat bar to browse for it, or drag the file and drop it into the chat box.

**3. Describe the business and the goal.** Tell Claude about the freelance business and which metrics matter, then ask for a dashboard that helps with business decisions. For example:

> I'm uploading my freelance invoices from this year. The formatting is inconsistent because I've been adding to the file all year. Create a cleaner version with a dashboard showing my total income, a breakdown by month, and my clients ordered by who has paid me the most.

**4. Open the result.** Claude organizes the data and adds features that make the file practical to work in: a filter on each column, frozen headers that stay visible during scrolling, trend charts and formatting. The dashboard reflects the metrics named in the prompt, which here are total income, monthly income and the client ranking.